A QA tester, Fatima, has a few minutes before a demo and wants a fast sanity test of the Zoom meeting embedded in her company's web app, without a full regression pass.

The "Quick Probes" in the Meeting SDK Web Client View preflight runbook fit that window. The runbook belongs to the Zoom plugin in Anthropic's knowledge-work-plugins repository, and it names three checks:

- Initialization and authentication succeed before any join or start attempt.
- The join or start flow completes once on the target platform, without stale state.
- Core media controls for audio, video and share respond to the expected events.

Fatima watches that init and auth finish first, runs a single join on the platform the demo will use, and then tries audio, video and sharing. The runbook is meant for use before deep debugging, so these probes come ahead of any longer investigation.